Keeping conversations across container restarts requires storing them outside the container. For the locally hosted Claude Agent SDK research agent, Anthropic's claude-cookbooks repository does this by mounting the folder `./sessions` at the container path `/data` while a FastAPI server handles requests. One command, issued in `claude_agent_sdk/hosting/docker/`, sets up both:

```bash
docker compose up --build
```

This arrangement is the hybrid mode of Tier 1, Local Docker.